**Data storage location for Claude Enterprise and the Anthropic API**

The storage location for customer data from Anthropic's commercial products, such as Claude Enterprise and the Anthropic API, is the US. This holds even though Anthropic may, by default, route customer traffic to select countries in Europe, Asia and Australia as well as the US. Anthropic may also process data for internal processes, such as safety-related review, product support or incident response, in countries where it or its affiliates operate.